A sysadmin preparing a shared workstation has uninstalled the Claude Code extension from VS Code and wants the previous user's bookmarks and per-session permission choices gone too.

To remove the Claude Code VS Code extension's bookmarks and each session's saved permission mode, he deletes the extension's storage directory. These commands apply to a local VS Code window, one per platform.

macOS:

```bash
rm -rf ~/Library/"Application Support"/Code/User/globalStorage/anthropic.claude-code
```

Linux:

```bash
rm -rf ~/.config/Code/User/globalStorage/anthropic.claude-code
```

Windows PowerShell:

```powershell
Remove-Item -Recurse -Force "$env:APPDATA\Code\User\globalStorage\anthropic.claude-code"
```

Other leftovers are stored elsewhere and need their own cleanup: sessions in `~/.claude/projects`, settings in `~/.claude/settings.json`, the `claudeCode.*` lines in VS Code user settings, and the saved login.